**A teammate set `"use_cache": false` on our web fetch tool months ago and lookups feel sluggish. Related? We mostly read reference pages that rarely change.**

It may well be. Bypassing the cache increases latency in Claude's web fetch tool, and stable reference pages aren't a case that calls for it. Disabling the cache is meant for two situations: a user explicitly asks for fresh content, or the page being fetched changes rapidly.

Remove the line, and `use_cache` returns to its default of `true`, which allows the tool to return cached content. The trade-off is that a fetched page might not always be the latest version at that URL. The parameter exists on `web_fetch_20260309` and later versions, so you can still set it to `false` on the requests that need current data.